The founder of a small startup answers support tickets herself and has linked only a couple of tools. She asks about a little-used feature, and nothing in those tools mentions it.

The customer-research skill in Anthropic's customer-support plugin plans for this. When no connected sources yield results, it tells Claude to perform web research on the topic and to ask the user for internal context. One suggested question reads: "I couldn't find this in connected sources. Do you have internal docs or knowledge base articles about this?" Another asks whether the team has discussed the topic before and whether there are chat channels Claude should check. A third reads: "Is there a subject matter expert who would know the answer?" The founder can respond by pointing to a design doc, a channel or the engineer who built the feature.